**Making an instruction apply to a whole Slack channel**

An instruction such as a standing role, a settled policy or a terminology rule is often meant for every teammate's requests in a Slack channel. Claude Tag keeps such instructions in channel memory, where a saved entry takes effect in the threads of everyone in that channel and reaches beyond the sender's own. Entries should stay brief, because lengthy ones crowd out the rest. To save one, begin the Slack message with `@Claude remember for this channel:` and write the instruction after the colon.